Rafael, a Rails developer new to the Model Context Protocol (MCP), opens his access log to debug a failing call and finds the same URL on every line. He asks a teammate whether anyone considered giving each operation its own address.

The authors of SEP-2243 did. That MCP proposal, created 2026-02-04, standardizes HTTP headers for the Streamable HTTP transport, and it acknowledges two advantages of path-based routing, where the URL path carries the request data. First, many web frameworks, including Flask, Express, Django and Rails, support it out of the box with minimal configuration. Second, URL paths are typically logged by default, which makes debugging easier.

The proposal still chose headers, so the operation Rafael is looking for travels in `Mcp-Method` and, for requests such as `tools/call`, in `Mcp-Name`. SEP-2243 is Final and serves as a historical record; the current specification is authoritative.